**First check when EFS eligibility samples don't work**

Suppose you are running the sample code that downloads the eligibility list for Enterprise Frontier Safeguards (EFS), or the sample that marks a customer as eligible, and something goes wrong. Rule out an outdated tool before anything else. Those samples require the newest release of the Claude client SDK or of the `ant` CLI, so a platform that offers EFS to its customers starts troubleshooting by updating whichever of the two it uses.